An on-call engineer at a food delivery company finds signs that someone got into the host relaying Claude's calls to internal order tools. She needs to know what to do, and in what order.

MCP tunnels on Claude Platform (research preview) have a defined response for a suspected compromise of the tunnel token, TLS keys or proxy host:

1. Stop the tunnel stack.
2. Detach the upstream MCP servers, the servers behind the tunnel.
3. Archive the tunnel, which invalidates its token and detaches its domain.
4. Report the suspected compromise to Anthropic support.
5. Re-provision a fresh tunnel and rotate any OAuth tokens that the affected MCP servers issued.
6. Inspect proxy, cloudflared and MCP server logs for the window of suspected compromise.

The log review comes before the new tunnel goes online, so provisioning it in step 5 does not yet restore service.